Philipp Burda, CPO of the wealth management platform Nevis, said: "The type of work our AI agents perform requires a combination of strong logical reasoning capabilities and deep finance domain expertise." He said Anthropic's models excel at both and outperformed other models on Nevis's internal, tailor-made evaluations. Those evaluations use a targeted set of synthetic datasets that closely approximate financial advisers' day-to-day tasks and processes. Nevis, which selected Opus 4.5 and Haiku 4.5, uses Claude models in its production agentic pipelines.